**Q: How do I expose Celigo Tools to an external AI agent? Does the Claude plugin cover it?**

It does. The Celigo plugin in the Claude marketplace has a skill named `building-mcp-servers`, which is for building Celigo MCP server resources. Such a resource is an endpoint that exposes Tools and builder-mode APIs to external AI agents and MCP clients. Celigo tools are reusable building blocks that encapsulate lookups, imports, transforms, and branching behind input/output contracts. The listed uses of `building-mcp-servers` include creating MCP servers and linking tools or APIs.